**Our Enterprise Frontier Safeguards platform application on Amazon Bedrock shows `eligible`. That means we're already enrolled, right?**

Not yet. The `eligible` status means that Anthropic approved your Enterprise Frontier Safeguards (EFS) platform application, and enrollment is a separate action you take. After turning off EFS and Enterprise Data Controls at the account level, opt your AWS account in to the platform program:

```bash
aws bedrock put-trusted-access-program-account-enrollment \
  --program-identifier anthropic-efs-platform \
  --opt-in enabled \
  --region us-east-1
```

Check the identifier carefully. The program you enable is `anthropic-efs-platform`, while `anthropic-efs` stays disabled for the account so that EFS is on only for eligible end customers' projects.